The `path` of an entry in Claude Desktop on 3P's `allowedWorkspaceFolders` key, which lists the folders Claude can use, may begin with `~` or with one of seven variable tokens: `%OneDrive%`, `%OneDriveCommercial%`, `%OneDriveConsumer%`, `%APPDATA%`, `%LOCALAPPDATA%`, `%USERNAME%` or `%XDG_DOCUMENTS_DIR%`. Each expands per user. A path that uses any other variable adds no folder, and neither does one whose variable is unset.

```json
{"allowedWorkspaceFolders": [{"path": "%OneDrive%"}, {"path": "~/projects"}]}
```